Because GitHub has no traffic-filtering runner for macOS or Windows, the anthropics/claude-agent-sdk-python repository restricts its e2e tests on those systems another way. A separate user without administrator rights runs them, and the operating system's firewall confines that user's outbound traffic to the Claude API. The scripts `.github/scripts/run-e2e-firewalled-macos.sh` and `.github/scripts/run-e2e-firewalled-windows.ps1` do this, while Linux runs stay on `ubuntu-24.04-firewall`. The job arranged this way, recorded as an exception to the firewall-runner rule, is `test-e2e` in `test.yml`.